**Microsoft Entra ID and the Azure secret store**

Microsoft Entra ID is what a self-hosted Claude Managed Agents server uses to authenticate to Azure Key Vault when `secret_store.type` is `azure_key_vault`. This is the same way the server authenticates for Microsoft Foundry. The other two cloud secret managers follow a similar rule: for AWS Secrets Manager and Google Cloud Secret Manager, the server authenticates just as it does for inference on AWS or Google Cloud.